**How to run the Claude Security plugin in Claude Code**

This guide covers starting the Claude Security plugin, which is in beta, checking changes with it, and getting a patch from it.

**Before starting.** You need a repository that you can clone; any such repository can be scanned. The scan takes place in your Claude Code session on your own machine, and it uses the Claude access you already have.

**Step 1: Install the plugin.**

**Step 2: Run the command.**

```
/claude-security
```

**Step 3: Choose an option.** There are three: Scan Codebase, Scan Changes and Suggest Patches. The first two look for vulnerabilities, and the third produces fixes.

**Step 4: If you use Scan Changes, decide where it runs.** You can run it locally before you commit, or in CI (continuous integration, the automated checks that run on a project's code).

**Step 5: Turn findings into a fix.** Suggest Patches takes confirmed findings and converts them into patches. An adversarial panel reviews each patch. What you receive is a `.patch` file, and Claude can apply that file and open a pull request with it.